Entries in `SDKBackgroundTasksChangedMessage.tasks` describe the live background tasks in a TypeScript Agent SDK session (Claude Code v2.1.203 or later). Each one has `task_id`, `task_type` and `description`, and the other four fields are optional. `subagent_type` requires Agent SDK v0.3.293 or later and names the subagent type on entries whose `task_type` is `"local_agent"`, for instance `general-purpose` or a custom subagent's name. `run_id` and `parent_task_id` require v0.3.292, and `ambient` requires v0.3.247.

```typescript
tasks: {
  task_id: string;
  run_id?: string;
  task_type: string;
  subagent_type?: string;
  description: string;
  parent_task_id?: string;
  ambient?: boolean;
}[];
```